**`GET /v1/dreams` (List Dreams)**

`GET /v1/dreams` is the List Dreams endpoint of the Claude API's beta Dreams feature. It returns the dreams in the workspace, ordered newest first. Each dream is an asynchronous job that draws on past sessions to produce a reorganized version of a memory store.

```
GET /v1/dreams
```